The social media video creation agent in Claude Academy's course on Claude with Google Cloud's Vertex AI is an example of a reasonably abstract tool set, meaning tools that Claude can combine creatively. Its four suggested tools are:

- `bash`, which provides access to FFMPEG for video processing, such as stitching images and sound into video
- `generate_image`, which creates images from text prompts
- `text_to_speech`, which converts text to audio
- `post_media`, which publishes content to social media